**I keep seeing "AI Fluency" mentioned alongside these diligence statements. How are the two connected?**

AI Fluency is an effort at Anthropic, and its Claude Academy tutorial on diligence statements was designed to help professionals develop practical, responsible approaches to collaborating with AI. Writing AI diligence statements and taking full responsibility for AI's outputs is a key component of AI Fluency.

The statement itself is a transparent acknowledgment of AI's role in your work, paired with your commitment to the final output. It covers what AI did, what you did and how you verified the result. Normalizing the practice is meant to help people build intentional relationships with AI use in a variety of settings.